BrightHire can retrieve interviewer scorecards and candidate assessments, according to its Claude marketplace listing. These records come from the user's own ATS, short for applicant tracking system. The listing's wording is "interviewer scorecards and candidate assessments from your ATS (e.g., Greenhouse)", so Greenhouse appears as an example of such a system, and it is the only one named there.